A logistics company runs Claude Enterprise with customer-managed encryption keys. Its IT lead, Henrike, has heard from a peer at another firm that staff there no longer pick between chatting and Cowork, and she wants to schedule the same change.

What her peer described is the unified Claude experience (the setting Chat and Cowork unified), which merges Chat and Cowork on web, desktop, and mobile. Although it is generally available for Claude Enterprise organizations, Henrike's company falls under an exception. It is not yet available for organizations that use any of these:

- zero data retention for Claude Code
- the HIPAA-ready configuration
- customer-managed encryption keys

Organizations in those three groups stay on their current configuration, so Henrike has no rollout to schedule yet.